**Briefing: the overnight run in Claude for Manufacturing**

Chain 3 is the unattended overnight run of the Claude for Manufacturing plugin. The plugin's general rule is that nothing is applied, sent, written or published without a yes, and overnight nobody is present to give one. The shared `approval-gates.md` file therefore places three constraints on the run: it cannot ask anything, it must not block, and it must not decide for the user.

**What it does instead of asking.** At any point where an attended run would ask before relying on something, Chain 3 is told to take three steps.

- It shows the result labelled provisional, so that the page is still useful at the 6am meeting.
- It shows both sides verbatim, meaning the spelling that each data source actually used.
- It lists what it relied on as proposed, awaiting approval, so that a person can accept or reject it on reading the page.

**What it never does.** According to the file, the run never applies a change silently and never presents a provisional figure as settled.

**Why it has no gate.** Chain 3 has no approval gate because it writes nothing. The list of proposals on the page does not change this, since the file states: "Listing a proposal on a page is not a gate."

**A related distinction.** The same file separates computing a figure from applying a fix. Counting how many records would join under a normalization requires no approval. Performing the join does require one.